Three kinds of accounts confuse the router in a veterinary appointment-notes product: a clinic that failed screening, a clinic that passed but was offered no special program, and one being downgraded. The developer asks where each belongs.

On Claude Platform, the first two are each a "customer without EFS": an end customer who isn't eligible for Enterprise Frontier Safeguards (EFS), or who gets neither EFS nor zero data retention (ZDR) from the platform. Create a user profile for such a clinic if it has none, and don't mark it as eligible. Its requests carry that profile's ID and go through the workspace without EFS. If Access Transparency is on there or organization-wide, Anthropic can refuse them, so ask the Anthropic account team first.

The third clinic is already on EFS, so it follows the separate procedure for moving a customer's traffic off EFS.